Three parties can set something in motion in an application that uses a Model Context Protocol (MCP) server: the model, the application code and the person using the app. Each party has a matching server primitive. When Claude makes the decision, the primitive is a tool. A decision made by the app's own code corresponds to a resource. An action started by the user maps to a prompt. These are MCP's three core primitives.